Serving clients in industries where data protection is paramount called for security and reliability, and keeping a support platform current called for a quick way to try new Claude models upon release. Amazon Bedrock supplied both for one customer support automation company, Anthropic's case study reports, and setup took few engineering resources. That company is Kodif, whose CEO Chyngyz Dzhumanazarov described the integration as "just as easy as hitting the API."